**Restoring or switching off a connected server**

When the ticketing integration drops, Haruto restarts his whole agent session to get it back. He would also like a settings panel that shows each integration's details and lets users turn one off. His integrations are MCP (Model Context Protocol) servers, and his app uses the Claude Agent SDK for TypeScript.

Version 0.2.21 added two methods for managing MCP server connections: `reconnectMcpServer()` and `toggleMcpServer()`. The first fits a reconnect button, and the second fits an on/off switch.

The release also extended `McpServerStatus`, the type describing a server's state. It gained `config`, `scope` and `tools` fields for richer server introspection, which supply the details for Haruto's panel. It also gained a `disabled` status, which his panel should recognize and display for servers in that state.